Finding out whom a Claude artifact itself was shared with after its settings changed means reading an `audience` array in the Compliance API activity feed (GET `/v1/compliance/activities`). The array shows the post-change state, and the same record identifies the artifact through `claude_artifact_id` and its version through `claude_artifact_version_id`. Records with this shape are logged when sharing settings are updated, under the type `claude_artifact_sharing_updated`.